**Q: I thought the Creative Value Lens was where you work out how much a project takes to produce. Have I mixed something up?**

You're thinking of its partner tool. Claude Academy's AI Fluency for Creative Work course has two lenses with different jobs. The Creative Value Lens describes what your work is for, using three kinds of value: Creative Expression, Human Connection, and Distinctiveness. The Production Lens describes what the work costs to make. The course teaches the Creative Value Lens first and introduces the Production Lens in the lesson that follows. Use the Value Lens for questions about purpose and the Production Lens for questions about cost.